Finding the least expensive Claude API configuration that still meets a quality bar requires measuring the candidates side by side on the same eval. Start with Opus and lower `effort`, which scales thinking and tool-use tokens, from high to medium to low. Then drop to Sonnet, reset effort to high and repeat, and finish with Haiku 4.5, which accepts no effort parameter. For each step, log how many cases pass, how many requests were made and what each task cost. This descending sweep, used in the Claude Cookbook cost optimization guide (August 9, 2026), is called a model-and-effort ladder.